A sales rep opens a help-desk ticket: he chose **Check for Updates…** in Claude Desktop on his Mac and got a message beginning "Your organization’s settings haven’t loaded yet". He also can't complete sign-in on the version he has, so he's stuck.

His company's machine-wide device management sets `bootstrapUrl` to its own bootstrap server, an HTTPS endpoint that returns each user's configuration. On macOS and Windows, Claude Desktop in that setup doesn't check for updates until it has applied a response from the server in that OS user account. Until then, **Check for Updates…** shows that message.

For most users, signing in where the server asks for it resolves the message, because the app can then apply a response. When users can't sign in with their installed version, the administrator distributes a newer version of Claude Desktop through MDM. The technician pushes the new build to his Mac that way.